**Letting a reviewer inspect agents without changing them**

A travel-booking startup wants its product manager to check how the itinerary agent has changed over time. She currently asks an engineer for screenshots, because nobody wants her to be able to edit it.

Claude Models on Google Cloud (Anthropic managed) controls access with Google Cloud IAM, and read access to agents is separate from write access. Grant her `roles/claude.viewer` (Viewer) on the Google Cloud project. It holds `agents.list` for `GET /v1/agents`, and `agents.get` for `GET /v1/agents/{agent_id}` and `GET /v1/agents/{agent_id}/versions`.

The engineers need `roles/claude.user` (User) or `roles/claude.admin` (Admin). Those two roles have the same reads plus `agents.create` (`POST /v1/agents`), `agents.update` (`POST /v1/agents/{agent_id}`) and `agents.archive` (`POST /v1/agents/{agent_id}/archive`). If the product manager calls one of those write routes, Google Cloud returns an HTTP 403 error.